Whether a bid can be filed on time depends on practical details: when it is due and in which time zone, how many working days remain, whether portal registration is done, what format rules apply, and which forms need signatures. Questions to clear up an ambiguity can be asked only before a cutoff that usually comes well ahead of submission. Skipping a pre-bid conference or site visit disqualifies the bidder when attendance is mandatory. Anthropic's grant-rfp-writer skill, in the Small Business plugin, calls these compliance mechanics in its go/no-go reference and regards them as deciding reachability rather than disqualifying in themselves.